**Different data for every session on a self-hosted sandbox**

When ten sessions each need a different CSV file, something has to tell each sandbox which file is its own. In Claude Managed Agents (beta), the link is made through the session itself. The code that creates the session records a file reference in `metadata`. Later, the spawn script or `--on-work` handler that launches the self-hosted sandbox retrieves that session, reads the reference, and places the file in the working directory ahead of the first tool run. This procedure is known as staging files for a session.